**I know how to delete regular Claude conversations. Do the same steps cover my Claude Duet data?**

Don't count on the conversation steps for that. Claude Duet has its own way to delete data, separate from deleting Claude conversations. The "Delete" option you use on a chat at claude.ai, in Claude for iOS or in Claude for Android is for removing conversations on consumer products such as Claude Free and Claude Pro. For Duet data, follow the dedicated Claude Help Center guidance on deleting your Claude Duet data.